**Tracing an alert to a computer**

Mei, the sole administrator at a translation bureau, received a collector alert that the organization's Claude Desktop policy was missing a limit somewhere. She searched the alert for a computer name and found none.

The Claude Desktop event `desktop_local_policy_check_failed` doesn't name the device. It reports that a policy limit is missing from the Claude Code managed settings on a device, and its attributes describe the session type (`tab`), the session (`session_id`), and, in Claude Desktop 19.28495.1 or later, the first kind of missing limit (`why`).

The route to the machine goes through the person. Mei identifies the user from the event's user attribution attributes and asks that user which computer they were on. On that computer, the warning in `main.log` or in the diagnostic report names the affected session types, the missing limits, and the fix.